At a car-wash franchise, a .NET tool that summarizes customer reviews should stop with a clear message when someone launches it on a machine lacking AWS credentials. The Anthropic C# SDK's Amazon Bedrock client supports that pattern: `AnthropicBedrockCredentialsHelper.FromEnv()` is awaited, and `?? throw` covers the unconfigured case.

```csharp
using Anthropic.Bedrock;
using Anthropic.Models.Messages;

AnthropicBedrockClient client = new(
    await AnthropicBedrockCredentialsHelper.FromEnv()
    ?? throw new InvalidOperationException("AWS credentials not configured.")
);

var response = await client.Messages.Create(new MessageCreateParams
{
    Model = "global.anthropic.claude-opus-4-6-v1",
    MaxTokens = 256,
    Messages = [new() { Role = Role.User, Content = "Summarize these reviews." }],
});
```

The `global.` prefix on the Claude Opus 4.6 model ID requests global cross-region inference, which routes to regions with available capacity. Because models numbered 4.6 or lower don't support API version `2026-10-21` on Bedrock, and the latest SDK sends it by default, pin an earlier SDK version to avoid a possible 400 error.